A 401 response from the Claude API signals an invalid or missing API key, and one path to it is a key that leaked after being hard-coded in an application. The fix is to take the key out of the code and provide it through the environment. The variable to set for this purpose is `ANTHROPIC_API_KEY`, for example from a shell:

```bash
export ANTHROPIC_API_KEY="your-api-key"
```